# Choosing between claude:// links and universal links for Claude Code on mobile

Two link styles lead to Claude Code in the Claude apps for iOS and Android. One uses the app's own URL scheme, `claude://`. The other is a universal link, an ordinary web address under `https://claude.ai/code/...` that the operating system can route to an installed app. Both reach the same Code routes.

**When you can't be sure the app is installed,** choose the universal link. A device with the Claude app opens it in the app; a device without it opens the link in the browser. Universal links can lead to the new-session composer, to an existing session, or to the composer prefilled with a GitHub repository, a branch, and prompt text such as "Fix the failing test."

**When you are building for a phone that has the Claude app,** such as a personal shortcut or a button in another app, the `claude://` scheme is available. Third-party apps, shortcuts, and web pages can all use it to open the Code tab, jump to an existing session, or prefill the composer.

**When some recipients may lack Claude Code,** keep in mind that `claude://` links depend on Claude Code access on the account and won't work without it.

**When the link was written for desktop,** look for `folder` and `file` parameters. Both are desktop-only, and the mobile apps ignore them. To steer a mobile user toward particular code, use `repo` with a GitHub repository in their connected account, and add `branch` alongside it if needed.